A script that builds the onboarding wiki for a veterinary clinic's appointment assistant joins one base address to a list of paths. Its author assumed that everything about Claude Fable 5.1 lives on a single site, so the generated link to the model's safety report points at the wrong domain.

The two documents that he wants sit on different hosts. The system card, which covers safety evaluations and deployment decisions for Claude Fable 5.1 and Claude Mythos 5.1, is on www.anthropic.com. The system prompt that Claude Fable 5.1 uses on claude.ai and the Claude apps is in the Claude Platform documentation on platform.claude.com. He switches his Python script to full URLs:

```python
FABLE_5_1_LINKS = {
    "system_card": "https://www.anthropic.com/claude-fable-5-1-mythos-5-1-system-card",
    "system_prompt": "https://platform.claude.com/docs/en/release-notes/system-prompts/claude-fable-5-1",
}
```